`CancelStatement` is the Amazon Redshift Data API action for cancelling a submitted SQL statement. The redshift-api skill reference in Anthropic's claude-tag-plugins repository gives its request as the statement's `Id` alone and its response as a boolean `Status`:

```json
{"Id": "..."}
```

```json
{"Status": true}
```

Cancellation is best-effort, so a `true` response does not guarantee that the query stopped. The reference says to verify the outcome with `DescribeStatement`, the action that reports a statement's current status.